**Our Claude connector asks users to pick a region before it connects. Can we still offer sign-up with their Claude account?**

Not with that picker in place. Sign-up with Claude from a connector, currently in beta, requires that Claude show no form before the connector connects. A region picker is such a form, and so is a field where the user types a server URL. Check two other properties while you are reviewing eligibility. The connector has to be a remote connector, and the **Authentication requirement** setting on its listing has to be **Always required**. A connector that misses any of these conditions doesn't meet the prerequisites for the **Continue with Claude** sign-up flow.